Kwame's trip-planning script reads only the first item of each reply from Claude and treats it as the function call. That ignores everything else in the reply. In the Claude Cookbook recipe "Tool search with embeddings" (November 24, 2025), a response with stop reason `tool_use` is handled by iterating over `response.content`, which can hold both `text` and `tool_use` blocks. The Python loop reads `block.name`, `block.input` and `block.id` from each `tool_use` block and collects one `tool_result` per call, with `tool_use_id` set to `block.id`. For an ordinary tool:

```python
tool_results = []
for block in response.content:
    if block.type == "text":
        print(block.text)
    elif block.type == "tool_use":
        result = mock_tool_execution(block.name, block.input)
        tool_results.append(
            {"type": "tool_result", "tool_use_id": block.id, "content": result}
        )
messages.append({"role": "user", "content": tool_results})
```

`mock_tool_execution` is the recipe's demonstration executor. The recipe uses `claude-sonnet-5-5` with beta header `advanced-tool-use-2025-11-20`.